**If I give Claude Tag a rule in Slack, doesn't it only apply to my own threads? Would each teammate have to repeat it?**

Not if you save it to channel memory, which holds the roles, answers and rules saved for a Slack channel. Start the message with `@Claude remember for this channel:` and what follows applies to everyone's threads in that channel, not just yours. For example:

```text
@Claude remember for this channel: headlines use sentence case, "sign up" is the verb and "signup" is the noun, and the product is never called a platform.
```

A rule saved once this way applies to every later draft in that channel, whoever asks for it. Keep saved entries short, since long entries crowd out everything else.